# Migration diary: a tutoring app leaves Claude Opus 5.5 for Claude Opus 5.6

An illustrative week for a team that calls the Messages API on the Claude API.

**Monday.** We changed the model ID to `claude-opus-5-6` in staging and every request succeeded. We aren't calling it done. Some changes affect an application without any error, including when thinking summaries arrive, how long compaction (beta) summaries run, the missing warning before context editing (beta) clears tool results, and responses that contain no text.

**Tuesday.** The panel that streams thinking summaries, the short accounts of the model's reasoning, sat empty on hard problems. Claude Opus 5.6 sends each summary only once the reasoning has finished. We could show progress another way or replace summaries with thinking titles, which are in beta. We chose our own indicator. The grading job goes through LiteLLM, so we raised its timeout. Any client that waits for text needs the same change.

**Wednesday.** We found a routing risk. We run two organizations, and our replay job picks either one. Claude Opus 5.6 thinking blocks work only in the account that produced them or a linked one, and elsewhere the API drops them. Each stored conversation now records its organization and is replayed through it. We also asked our account team about linking the two.

**Thursday.** Capacity review. On the Claude API, Claude Opus 5.6 and Claude Opus 5.5 share rate limits, and that includes our custom limits.

**Friday.** Claude Opus 5.6 has its own ramp limit, separate from those shared limits. We canceled the single cutover and will move the heavy traffic over in stages.